Leaving the model unset is the recommended starting point for a Claude Code slash command, which then inherits it from the conversation; a value should be added only for a specific need. Where speed matters, `haiku` is the suggested choice when possible, while `opus` is meant to be kept for tasks that are genuinely complex. Trying a command on different models helps find the right balance. These are the plugin-dev frontmatter reference's best practices for the `model` field.

```yaml
model: opus     # Maximum capability for complex tasks
```